Setting a member's new personal spending cap and closing out their pending increase request happen together in one Claude API call. The cap that gets written is a per-user spend limit, it belongs to the member who submitted the request, and its value comes from `amount`. The request moves to `approved` as part of the same operation. That operation is the beta endpoint Approve Spend Limit Increase Request, reached at `POST /v1/organizations/spend_limit_increase_requests/{spend_limit_increase_request_id}/approve`.